**My spreadsheet has `claude-opus-5-6` input on the Claude API at $4 per thousand tokens, and the totals look frightening. Did I get the unit wrong?**

You did. Input to `claude-opus-5-6` costs $4 per 1M tokens, so your sheet overstates it by a factor of a thousand. Dividing $4 by 1,000,000 gives $0.000004 per token, and that is the multiplier to apply to a token count when you estimate this model's input cost. A prompt of 250,000 tokens therefore comes to $1.00 of input. The rate is for input tokens on `claude-opus-5-6`. In TypeScript, with a count from `client.messages.countTokens`, the calculation is one line:

```typescript
const countResponse = await client.messages.countTokens({
  model: "claude-opus-5-6",
  messages: messages,
});

const estimatedInputCost = countResponse.input_tokens * 0.000004; // $4/1M tokens
```